**A morning with Claude voice mode on a phone**

Marco opens the Claude app on Android in his kitchen and taps the sound wave icon to start voice mode. The room is quiet, which suits hands-free mode, the default in which Claude listens continuously; it works best when just one voice is detectable. He speaks at his usual speed without forced pauses. His question about interview preparation has three parts, so he asks them one by one. When Claude heads toward the wrong company, he simply starts talking, and Claude stops and listens.

On the crowded train platform, other voices surround him. He switches to push-to-talk mode, holding the button while he speaks and releasing it when done.

Aboard the train, Claude's replies turn choppy. Three causes are worth checking in that situation: an unstable internet connection, other apps using significant system resources, and low battery, since voice processing consumes more power than text. Marco closes a game running in the background and plugs in a power bank.

A few minutes later Claude stops answering altogether. He checks whether he has reached his plan's usage limits, which voice conversations count toward, and finds he has not. He then exits voice mode, re-enters it, and waits until his connection is stable before repeating the question.